**I always figured `low` effort would wreck quality on anything serious. Has Anthropic measured it on research or knowledge work?**

It has, and the loss was small there. Effort is a per-request setting that trades cost for intelligence. When Anthropic ran Claude Fable 5 on WideSearch, DeepWideSearch, BrowseComp and GDPval, `low` effort gave up 1 to 3 points while taking a third to a half off the cost per task. That result covers Claude Fable 5 on those four benchmarks only. Across Anthropic's wider measurements, lower effort scored up to 34 points lower depending on the task and the model, so your concern holds for some workloads. Many of the benchmarks Anthropic uses are also public, so test `low` on your own tasks first.